**Q: Can I skip my claude.ai connectors for just one Claude Code session without editing any settings file?**

Set the environment variable `ENABLE_CLAUDEAI_MCP_SERVERS` to `false` for that session, and Claude Code turns off the claude.ai MCP connectors it would otherwise fetch. The settings-file equivalent is `disableClaudeAiConnectors` set to `true`. The two controls can only switch connectors off, not undo each other: whichever one disables the connectors, the other can't turn them back on. If a settings file has `disableClaudeAiConnectors` set to `true`, the variable won't restore connectors for a session, and if the variable is `false`, a `false` in the setting won't restore them either.